The bug in a wedding-venue sourcing agent appeared one request late. Its Python code condensed the conversation, told `claude-opus-5-6` how many tokens were left on that call, and then went back to the original settings for the calls that followed.

Claude's task budget, an advisory token allowance for an agentic loop (beta header `task-budgets-2026-03-13`), needs the carried-over value on every later request. The server has no memory of tokens spent in messages the client removed, and `remaining` defaults to `total` whenever it is omitted. Sending it only on the compacting request is therefore not enough.

```python
output_config = {
    "task_budget": {
        "type": "tokens",
        "total": 128000,
        "remaining": 128000 - tokens_spent_so_far,
    },
}
```

The developer should reuse this `output_config` for each subsequent call. Here `tokens_spent_so_far` is the usage of removed messages, and it changes only at the next compaction.